**Q: When I use Git worktrees with Claude Code, how do folders, branches and instances line up? Does each folder hold only the files I'm changing?**

Each folder holds a complete copy of the codebase, not only the changed files. The mapping is one to one: a Git worktree is a separate directory that corresponds to a separate branch, and one Claude Code instance runs in it.

```
Folder One (branch feature_a)    Folder Two (branch feature_b)
  main.py                          main.py
  tools/document.py                tools/document.py
  tools/math.py                    tools/math.py
```

Both folders start with the same files. The instance on `feature_a` and the instance on `feature_b` work in total isolation, so either can edit `main.py` without disturbing the other's copy.